**Q: My stream-json parser has started receiving `system/informational` messages that it never saw before. What are they?**

They carry warnings and notices raised during a turn. Version 0.3.283 of the Claude Agent SDK for TypeScript changed stream-json output to include them as `system/informational` messages. Earlier versions dropped those warnings and notices from the stream, which is why your parser never met them. A host that reads stream-json output on 0.3.283 or later should expect this message kind to appear, and it can show or log the messages so that warnings from the turn reach someone.